`stream.try_next()` reads the next event from a Claude Managed Agents (beta) session's event stream in the Rust SDK. It can fail, or the stream can end, before the agent's turn is over. Leaving the loop below for either reason therefore does not show that the turn has finished.

```rust
let events = client.beta().sessions().events();
let mut stream = events.stream(&session.id).await?;
while let Some(event) = stream.try_next().await? {
    // handle the event
}
// reaching this line does not prove the turn is over
```

A client in that position opens the stream again and reads the event history.